An unexpected caller in the logs for your Amazon S3 bucket or your customer-managed key is a reason to contact your Anthropic account team. You find such a caller by reading logs that you already hold, namely AWS CloudTrail and the audit log of the key. This is how an organization on Claude Platform sees who reaches the resources that it connected for Enterprise Frontier Safeguards, a beta feature.